Mei maintains internal tooling at a logistics firm and is building a small admin page for the company's Claude API organization. The page should show the workload identity federation rules that exist and offer a button to add another.

Two Claude API endpoints on a shared path serve that design. To fill the table, her backend calls List Federation Rules. To handle the button, it calls Create Federation Rule:

```
GET  /v1/organizations/federation_rules
POST /v1/organizations/federation_rules
```

`GET` lists and `POST` creates. Before writing the backend, Mei has to settle authentication, since Admin API keys are not accepted on either endpoint. What both require is an OAuth access token with the `org:admin` scope. Such a token comes from `ant auth login --scope org:admin` or from a workload identity federation rule.